`input_transformations` entries in Claude API responses are one of two things to log for preserved thinking, the check that ties each thinking block to its preceding conversation on models such as Claude Fable 5.2. The other is the 400 errors returned when a request fails the check. An integration chooses `"drop_block"` (lose the affected reasoning and keep serving) or `"error"` (fail the request) for `prefix_mismatch_behavior`. Logging is expected under either choice, so the effects of the setting stay visible.